**Q: Our managed MCP `toolPolicy` has an old `"outlook_*"` key that I assumed did nothing. Can I ignore it?**

Review it instead. Claude Desktop v1.20186.0 (2026-07-09) added `*` wildcard matching for managed MCP `toolPolicy` keys in third-party (3P) deployments. Partial wildcard keys such as `"outlook_*"` that already sat in existing configurations took effect with that release. This includes any `allow` wildcards, which pre-approve the tools they match, so a forgotten `allow` pattern can approve more tools than you intended. Exact keys and the standalone `"*"` key behave as before. Go through your policy for partial wildcards and confirm that each one matches only the tools you mean.